Priya builds a question-answering tool over her company's annual research review. She split the report into small pieces of text, called chunks, and stored them for search. Now a query returns a paragraph about stability fixes, and nothing in that paragraph says which project or part of the report it came from. The right passages often don't surface at all.

The technique that fits is contextual retrieval, taught in Claude Academy's "Claude with Amazon Bedrock" course. It improves the accuracy of a RAG (retrieval-augmented generation) pipeline by addressing this exact problem: once a document is split, each chunk loses its connection to the broader document. Priya would send each chunk to Claude along with the original report, ask for a short snippet that places the chunk in the whole, and store snippet and chunk together. The gains are largest on complex, cross-referenced documents.